**Beta status of the Managed Agents MCP connector**

The Managed Agents MCP connector, Claude's way of joining agents to Model Context Protocol servers, carries beta status, and its beta header is `managed-agents-2026-04-01`. Four platforms offer it, each of them in beta:

- Claude API
- Amazon Bedrock
- Claude Platform on AWS
- Claude Models on Google Cloud (Anthropic managed)

Amazon Bedrock differs from the others in setup: AgentCore Gateways replace server URLs there, and the default permission policy is different.